The `check` field of `BetaGoogleManagedStorageFailedCheck` says which bucket verification check failed, in the Claude API's beta Google-managed data controls for Claude on Google Cloud's Agent Platform. It has eleven values: `label_mismatch`, `location_mismatch`, `encryption`, `versioning`, `bucket_settings`, `lifecycle_rules`, `deletion_policy`, `grant_mismatch`, `kms_key_refused`, `probe_failed` and `project_not_verified`. The list is open, because Anthropic may add values.